`Anthropic.Models.Beta.Sessions` supplies the C# types for sessions in Claude Managed Agents (beta), and `client.Beta.Sessions.Create` is the method that starts one. The request doesn't redefine the agent or the environment. It points at ones that already exist: `Agent` receives the agent's ID and `EnvironmentID` receives the environment's ID.

```csharp
using Anthropic.Models.Beta.Sessions;

var session = await client.Beta.Sessions.Create(new()
{
    Agent = agent.ID,
    EnvironmentID = environment.ID,
});
```

Here `agent` and `environment` are the objects returned when those resources were created earlier.